A game studio lets Claude read from `status.example.com` in its live-operations Slack channel. The team now wants Claude to post to that host too, with no change to which hosts are reachable.

Access to the host comes from a domain entry, a rule in a Claude Tag Bundle that allows or blocks Claude's requests to named hosts. The Claude Tag API (beta, Claude Enterprise organizations only) can update it. With the Python SDK, pass the entry's `apr_` ID first and the Bundle's `capp_` ID as `bundle_id`:

```python
client = anthropic.Anthropic()

domain = client.beta.organization.claude_tag.bundles.domains.update(
    "apr_01Tk7mWb4XcQ9dF2yLs8Vn3e",
    bundle_id="capp_011CZkZjLP1cWxj5EtMmdgbq",
    match={"methods": ["GET", "HEAD", "OPTIONS", "POST"]},
)

print(domain.match.methods)
```

The hosts stay as they were because `match` leaves them out. All four methods are listed because the new list replaces the stored one. Printing `domain.match.methods` shows the result. The Enterprise Admin API key needs the `write:claude_tag` scope.